Henrik does climate modeling on a university cluster. The address that he normally logs in with sends him to one of several login nodes, and he never knows which. He saved that shared address in Claude Desktop and now plans to leave a Claude Code task running while he is away.

A Claude Desktop SSH session runs Claude Code on one remote machine, and the task stays on that machine. When the value in the **SSH host** field leads to several machines, nothing ties a reconnection to the one running the task.

Henrik should save the hostname of a single login node in **SSH host** before starting the task. The field accepts a `user@hostname` address or a name from `~/.ssh/config`. With one machine's hostname saved, Desktop reconnects to the machine where his task is running.